**A short glossary of Claude API limit terms**

**Spend limit.** The maximum monthly cost an organization can incur for Claude API usage. It is one of two limit types that exist to mitigate misuse and manage capacity.

**Rate limit.** The other type, which is the maximum number of API requests an organization can make over a defined period of time. A spend limit is about money across a month, and a rate limit is about request volume across a time window.

**Service-configured limit.** A limit that the API itself enforces at the organization level.

**User-configurable limit.** A limit that an organization sets for its own workspaces, in addition to the service-configured limits. A company with separate workspaces for experiments and production could set a limit on the experimental one, for example.

**RPM.** Requests per minute, a unit in which rate limits are stated. The stated period is not always the interval over which enforcement happens. A rate of 60 RPM might be enforced as 1 request per second, so a short burst can trigger rate limit errors even when the total for the minute stays under 60.

**Token bucket algorithm.** The method the Claude API uses for rate limiting. Capacity is replenished continuously up to the maximum limit, with no reset at fixed intervals. An application that has used up its capacity regains it gradually, and the start of a new clock minute is not a moment when the whole allowance returns.

**Burst.** A cluster of requests sent close together. Because of shorter enforcement intervals, a burst can exceed a limit that the same requests, spread evenly, would stay within.